How much can Anthropic do with the KMS key that encrypts your Amazon S3 bucket? In customer-owned storage for the Enterprise Frontier Safeguards beta, the answer depends on the IAM role. One role gets no key permissions at all, and that is `media-erasure`. One can only call `kms:Decrypt`, and that is `read`. Four hold both `kms:GenerateDataKey` and `kms:Decrypt`: `ingest`, `maintenance`, `transcripts` and `review`. The widest set, `kms:GenerateDataKey`, `kms:Decrypt` and `kms:DescribeKey`, goes to `verify`.